Fatima's support-desk client asks a Model Context Protocol (MCP) server to report several kinds of change. Then it waits. When nothing comes, she can't tell whether nothing has changed, whether the server is listening yet, or whether it ignores one of the kinds she asked for. Her workaround is a fixed delay and a guess.

MCP 2026-07-28 removes the guess with `notifications/subscriptions/acknowledged` (type `SubscriptionsAcknowledgedNotification`). The server sends it for two purposes: to confirm that a `subscriptions/listen` subscription has been established, and to report which notification types it agreed to honor. The honored types appear in `params.notifications`, which holds a subset of what the client requested. An unsupported type is omitted, such as `promptsListChanged` when the server has no prompts. Fatima replaces the delay with a wait for this message and compares its `notifications` value with her request.